**Q: My understanding is that auto-reload compares my total Console balance to the threshold, so the $100 from Claude Max should keep it from firing. Correct?**

That's not how it's calculated. Auto-reload in the Claude Console is based only on your purchased credit balance. API credits included with a Max, Ultra, or Team plan aren't counted toward it. When the purchased balance reaches the threshold you set, auto-reload triggers, even if included credits remain. So the $100 USD from Max won't hold off a reload. To predict when one will happen, compare your threshold against the purchased balance alone and leave the included credits out of the sum.